A baseball analytics site has an agent that queries decades of box scores with tools and writes a scouting report. On Claude Sonnet 5 at `max` effort, long jobs come back as pages of reasoning and a report that stops mid-sentence.

The response's stop reason confirms the cause:

```text
stop_reason: "max_tokens"
```

In the Claude API, `max_tokens` is a hard limit on total output, covering thinking plus response text. Adaptive thinking, on by default on Claude Sonnet 5, can use a large share of that budget on long tasks. When the budget is tight, the result can be almost entirely thinking followed by a truncated answer.

At `high`, `xhigh` or `max` effort, leave headroom in `max_tokens` for thinking and tool calls. The site has two fixes: raise `max_tokens`, or drop to `medium` effort.